Suppose a person whom you haven't added as a test user tries to sign in to your product with their Claude account while your OAuth app is still in testing. They're shown a message that the app is in testing. Should they come back to your app afterward, the result that Sign in with Claude (beta) delivers to it is `access_denied`.